Getting a company's newest filing of a given form with the `edgartools` Python package takes three steps: look the company up by ticker or CIK, list its filings with a form filter ("10-K", "10-Q", "8-K", "DEF 14A" and others), and take the latest one. The result has `form`, `filing_date` and `accession_no` attributes, while the company object offers `name`, `cik` and `industry`. The Research Desk workshop's `edgartools-sec-data` skill does this with `Company`, `get_filings` and `latest`.

```python
from edgar import Company

company = Company("NVDA")
latest_10q = company.get_filings(form="10-Q").latest()
```